When an agent is partway through its work in a Claude Managed Agents session (beta) and you want to cut in, you send the session an event. The request goes to `POST /v1/sessions/$SESSION_ID/events`, the same endpoint that accepts user messages. Its body holds a single event that carries only a type, and that type is `user.interrupt`. With cURL, the call looks like this:

```bash
curl -X POST https://api.anthropic.com/v1/sessions/$SESSION_ID/events \
  -H "Content-Type: application/json" \
  -H "x-api-key: $ANTHROPIC_API_KEY" \
  -H "anthropic-version: 2026-10-21" \
  -H "anthropic-beta: managed-agents-2026-04-01" \
  -d '{"events": [{"type": "user.interrupt"}]}'
```